Charts, tables and references each have a target in the Word report that follows a company's quarterly earnings. The 8-12 charts should all be embedded across the document, summary tables number 1-3, and a full list of sources must be included with hyperlinks a reader can click. Claude receives these instructions from the earnings-analysis skill, which is part of the earnings-reviewer agent plugin in Anthropic's anthropics/financial-services repository.